To fill a staging database, a ticketing startup asks Claude Haiku 5.5 for enormous files of made-up events, venues and seat maps. A script requests each file in halves and glues them together, and the seams often contain duplicate rows. Nobody needs the results before the next morning.

The halving exists because the synchronous Messages API caps output from `claude-haiku-5-5` at 128K tokens. A higher ceiling of up to 300k output tokens is available in beta, and it takes two things together: submit the work through the Message Batches API, and include this beta header value:

```
output-300k-2026-03-24
```

The raised limit belongs to that pairing, so an ordinary synchronous call stays at 128K. Moving the overnight job to batches also lowers the bill, since Batch API requests get a 50% discount on input and output for Claude Haiku 5.5.